**The `print-access-token` command as a token source for cURL**

`gcloud auth application-default print-access-token` prints an access token from Application Default Credentials on any machine that has the gcloud CLI. Raw HTTP and cURL calls to Claude Models on Google Cloud (Anthropic managed) send that token in the `Authorization: Bearer` header:

```bash
-H "Authorization: Bearer $(gcloud auth application-default print-access-token)"
```

These tokens are short-lived. Run the command again whenever a token is needed instead of storing its output.